An aggregate trend may turn out, once it is broken down by segment, to come from one particular cohort. Testing for that is one of three correlation checks in a product metrics review, alongside seeing whether two metrics move together and whether leading indicators foretell shifts in lagging ones. Claude is given these checks by the metrics-review skill, which ships in the Product Management plugin of Anthropic's anthropics/knowledge-work-plugins repository.